**Sysadmin here. What machine-level jobs do people hand to the Claude API's bash tool?**

The usual system tasks are checking resources, managing processes and setting up the environment. The bash tool is client-side: Claude asks for a command, and your application runs it in a bash session that it owns.

```bash
df -h && free -m                              # check resources
ps aux | grep python                          # manage processes
export PATH=$PATH:/new/path && echo $PATH     # set up the environment
```

The `export` example stays in effect for later commands because your application keeps one bash process alive across tool calls, so environment variables persist. Run that process in an isolated container or virtual machine, as the least-privileged user that can do the work.